**Someone changes `workspace_uuid` in my stored copy of an Access Transparency event. Will the proof check notice?**

No, that field sits outside the proof. The Access Transparency log (beta) commits to leaves, each a deterministic serialization of an event's documented fields. Successful verification establishes that the leaf fields of the event you hold are, byte for byte, what Anthropic committed to the log.

Fields that the Activity Feed serves but that no leaf version includes are not covered, and `workspace_uuid` is one of them. The same limit applies to fields added to events later: a new field is covered only once a leaf version includes it. When you report an event as verified, the claim extends to its leaf fields only.